# Skills and MCP Servers in Claude Code 2.1.332

Claude Code is Anthropic's agentic coding tool for the terminal and IDE. Version 2.1.332 changed where its skills can come from, what they may be called, and what they may run while loading.

**A new origin.** The release let MCP servers supply skills, as a beta feature. A skill of this kind is listed in the `/` menu in the form `server:skill`, with the server's name before the colon. Skills from anywhere else kept the names they already had.

**A reserved name.** On Macs with computer use turned on, `computer-use` became a reserved skill name. A user's own skill or command with that name no longer loads, and a notice at start-up tells the user to rename it. Both conditions matter: the reservation applies on a Mac, and only with computer use on.

**A check at load time.** Skills and commands can contain inline shell commands. The new `PreSkillShellCommand` hook event can refuse those commands as the skill or command loads. It carries a compatibility warning: on 2.1.331 and older, a settings file that names the event opens a dialog at start.

**Code Mode and MCP tools.** The same release adjusted tool search in Code Mode, so that a long MCP tool description is shown whole where it fits. Anthropic's stated reason was that a cut description could lead to wrong calls. Code Mode gained other improvements in 2.1.332 as well. On resuming a session, Claude is told up front that its earlier script variables are gone. It also confirms before discarding worktree changes, reads artifact files before publishing them, and updates an existing artifact instead of creating a second one.